**`limits.max_event_read_bytes` versus `limits.max_model_request_bytes`**

`limits.max_event_read_bytes` measures what a self-hosted Claude Managed Agents server loads: the bytes of one thread's events that it reads into memory. `limits.max_model_request_bytes` measures what the server sends: the bytes of messages in a single model call. The two guard different things but share a consequence, since either can end a very long or large session permanently. They also share a rule for overrides. A value other than the default should be at least 1 MiB.